People on a Claude Pro, Max, Team, or Enterprise plan who want Claude's help while working on slides can get it inside PowerPoint itself. All four of those plans have general availability of a PowerPoint add-in that integrates Claude into the process of making presentations, from drafting a deck to revising individual slides. The name of that add-in is Claude for PowerPoint.